Once a Model Context Protocol (MCP) feature has been deprecated, its terms cannot be adjusted informally. Giving implementers more time, cutting the timeline short (which MCP calls expedited removal), or returning the feature to Active status each alters the original deprecation or removal, as would any other such revision. The feature lifecycle policy routes all of these through the same instrument, a SEP, short for Specification Enhancement Proposal.